Kenji installed a formatting plugin in Claude Code and expected its hooks to fire, but nothing happened. The plugin was enabled, and he spent an afternoon rereading its hook scripts for a bug that wasn't there. Months earlier he had enabled a different plugin that happened to have the same name.

A plugin's hooks can be left out because another enabled plugin has the same name. Claude Code 2.1.296, released October 9, 2026, made this visible by adding a note in `/plugin` on the plugin whose hooks are left out for that reason.

For silent hooks like Kenji's, the first step is to run `/plugin` on version 2.1.296 or later and look at the plugin's entry. If the note is there, the cause is the name clash with another enabled plugin.